A marketer holding the same creative in several aspect ratios can have those versions grouped into a single Meta ad. The rest of a launch on Facebook and Instagram can be assembled in the same conversation: searching targeting, estimating reach, and creating the custom audiences, ad creatives, ads, ad sets and campaigns. These build-and-launch abilities are what Extuitive lists in the Claude marketplace for its plugin, Lena.